**Troubleshooting Claude Code configuration: five things to check**

*A value in my user or project settings doesn't win.* Find out whether your organization uses managed settings. IT or DevOps enforce these org-wide, and user and project settings cannot override them. They arrive from Anthropic's servers through the admin console, on eligible configurations only, or they are deployed to your device at an OS-level path outside `~/.claude`. Their purpose is security policy, compliance requirements, or standardized tooling across a fleet.

*I can't tell whether my model supports effort.* The effort level controls adaptive reasoning, in which the model decides whether and how much to think on each step. It is supported on Fable models, Opus 4.6 and later, Sonnet 4.6 and later, and Haiku 5.5. Raising it brings more thinking tokens and deeper reasoning, and lowering it is faster and cheaper.

*I set `MAX_THINKING_TOKENS` and want to know where it applies.* It caps thinking tokens on models with a fixed thinking budget. The other way to adjust extended thinking, the step-by-step reasoning done before a response, is the effort level.

*My skill or subagent file has YAML settings and I doubt they're placed correctly.* That block is frontmatter. Its opening `---` must be the file's first line, and a closing `---` ends it. Skills, subagents, output styles, and rules each accept their own fields, so `description` is a skill example and `tools` a subagent example. Everything after the closing line is treated as instructions.

*I put a slash command in an MCP server's `command` field.* For a local stdio server, Claude Code starts a process from `command` and `args`. Those fields are unrelated to commands typed at the prompt.